**Regular expressions that strict mode rejects**

Not every regular expression works in the `pattern` field of a strict tool (`strict: true`) on the Claude API. Lookaheads and lookbehinds have to be taken out and syntax mistakes corrected; any of these triggers `Invalid regex in pattern field: ...`. A second group consists of features that strict mode is unable to compile, with backreferences, word boundaries and large `{n,m}` ranges as examples. Those call for a simpler expression and are reported as `Unsupported regex feature in pattern field: ...`, where the dots represent variable text.